**Q: Can I try out a new URL for Inference hooks without saving it first? And what comes back if it works?**

Yes. **Test connection**, in the endpoint dialog box for Claude Enterprise Inference hooks, sends a synthetic test prompt to the URL and headers typed in the form at that moment, not to the saved ones. The catch is that stored header values aren't used, so re-enter them before testing.

On success you see two things. One is the verdict, allow or deny, that your AI security server returned for the test prompt; a deny-everything default shows up here before you start enforcing. The other is the round-trip time Anthropic measured for that one request, made on a new connection and including the connection handshake.